**Our Claude Platform on AWS account was set up under a coworker's email. Can I add mine for the BAA record once the agreement is accepted?**

Add it beforehand. Anthropic emails the record of your Business Associate Agreement (BAA) acceptance to the account setup address, and the chance to enter one more address for a copy comes before you accept.

Two limits apply to that second address. It has to be in the same domain as the account setup address. And if the setup address uses a public email provider, you can't add a second address at all.

Separately, if any workspace has a customer-managed encryption key, Anthropic might not email the record. You then download the BAA from the **HIPAA compliance** card in the Claude Console after accepting.